**`CLAUDE_CODE_PROCESS_WRAPPER`**

`CLAUDE_CODE_PROCESS_WRAPPER` makes Claude Code launch the processes it starts from its own binary through a corporate launcher. One such process is the background service that hosts agent view sessions. The value is an argv prefix, for example `/opt/corp/launcher`. Put it in the `env` block of user or managed settings rather than exporting it in a shell, so that the detached background service inherits it. Project and local settings cannot set it. It requires Claude Code v2.1.208 or later and is ignored on Windows.

```json
{
  "env": {
    "CLAUDE_CODE_PROCESS_WRAPPER": "/opt/corp/launcher"
  }
}
```